Code that sets `thinking.type` to "enabled" along with `budget_tokens` needs attention when it moves to a newer Claude model. On Claude Sonnet 4.6 and Claude Opus 4.6 that combination is deprecated, and on models later than those it is not accepted. This manual way of controlling thinking, which comes from earlier Claude models, is called extended thinking.